**Troubleshooting: API charges appear although you have a Claude subscription**

*Symptom.* You are logged into Claude Code with a claude.ai subscription, yet pay-as-you-go charges show up on an API account.

*Likely cause.* The `ANTHROPIC_API_KEY` environment variable holds a key. Whenever it does, Claude Code usage is billed at API rates to the account that the key belongs to, even with a subscription login or a login to a different Console account. A common origin is a line added to a shell configuration file and then forgotten.

*Diagnosis.* Run `/status` inside Claude Code to see which authentication method is active. Then inspect the variable itself from a terminal outside Claude Code:

```
# macOS/Linux
echo $ANTHROPIC_API_KEY
```
```
:: Windows CMD
echo %ANTHROPIC_API_KEY%
```
```
# Windows PowerShell
echo $env:ANTHROPIC_API_KEY
```

*Fix for zsh.* Remove the key from `~/.zshrc`, the zsh config file. The `sed` command differs by platform, since the macOS form carries an empty `''` argument and the Linux form does not.

```
# macOS
sed -i '' '/ANTHROPIC_API_KEY/d' ~/.zshrc
source ~/.zshrc
```
```
# Linux
sed -i '/ANTHROPIC_API_KEY/d' ~/.zshrc
```

*Fix for Windows.* Delete the variable from the System Environment Variables settings to remove it permanently.

*If the problem persists.* Restart the terminal, because skipping the restart after changing environment variables is another frequent mistake. Confirm the result with `/status` rather than assuming that the subscription is now in use.